A developer building searchable records of a housing co-op's Zoom board meetings wants each saved line tied to whoever said it, and wants to keep only finished text.

The Zoom plugin's AI Integration guide, in Anthropic's knowledge-work-plugins repository, handles this in its example for Zoom's built-in transcript, which arrives through RTMS (real-time media access):

```javascript
rtmsClient.on('transcript', (data) => {
  const { text, speaker_id, is_final } = data;
  if (is_final) {
    transcriptStore.append(speaker_id, text);
  }
});
```

Each `transcript` event carries three fields: `text`, `speaker_id` and `is_final`. The handler stores a segment only when `is_final` is true, and it files the text under the speaker by passing `speaker_id` to `transcriptStore.append()`. Segments whose `is_final` is false are not stored. The co-op's record would then hold final segments, each attached to a speaker ID.